A borderless Zoom meeting frame that spans the full width and stands 600px tall uses `style="width: 100%; height: 600px; border: none;"`. The same frame is granted `allow="camera; microphone; display-capture; autoplay; clipboard-write"` and `sandbox="allow-scripts allow-same-origin allow-forms allow-popups"`, so autoplay, clipboard writing and popups are included. These values make up the basic iframe embedding example in the Zoom plugin's Web SDK Embedding guide for Claude.